Submit `/hepl` in an interactive Claude Code terminal session and no command executes. Claude Code compares the name with the commands and aliases that this session's menu lists, picks the nearest one, and proposes it, here `/help`. A name with no near neighbor gets no proposal, so the reply ends right after what you typed. This response to an unmatched `/` name is the `Unknown command` message, which for this typo reads `Unknown command: /hepl. Did you mean /help?`.